Before letting colleagues run a sample agent chat project on a shared machine, a systems administrator named Ingrid wants to know exactly what the agent inside it is able to reach.

In the Simple Chat App demo from anthropics/claude-agent-sdk-demos, the agent has access to eight tools: Bash, Read, Write, Edit, Glob, Grep, WebSearch and WebFetch. When one is being used, the server tells the client with a WebSocket message:

```
{ type: "tool_use", toolName: string, toolInput: {...} }
```

That tool list matters because the Claude Agent SDK is integrated directly on the demo's server. The README notes that the agent has tools like Bash, file system operations and web requests, and for production it suggests considering a separate container or service for the SDK for better security isolation. It also warns that the demo has no authentication, so currently anyone can access any chat.